**Q: A crop-and-magnify tool for Claude only matters for tiny text, right? My chart labels are all large, so I figured I could skip it.**

Small text is only half of the failure mode, and geometry is the other half. Claude sees an image in 28×28-pixel patches. When two chart lines sit roughly 8 pixels apart, the gap is a fraction of one patch, and a question about which line is higher cannot be resolved at patch granularity without magnification.

The Claude Cookbook zoom-tool recipe demonstrates this with a case tuned for claude-fable-5. At month 48 of a six-series chart, the Widget-A and Widget-E lines are about 26 units apart, roughly 8 pixels, with a genuine crossing nearby. A zoom tool crops that region from the full-resolution original and returns it magnified so the lines separate. Readable labels don't remove the need for it if you ask about near-ties or crossings.